Allowlisting in Claude Code lets frequently used safe commands be approved in advance, which mitigates prompt fatigue from answering repeated permission prompts. An allowlist can be set at three levels: per user, per codebase or per organization. The user remains responsible for reviewing the code and commands that Claude Code proposes, checking them for safety before approval.